Whenever a translation bureau starts a new language team, a script creates most of the team's setup. One step stays manual: the operations lead signs in to the Claude Console and types in how much Claude traffic the team's workspace may use. Typos have slipped through twice.

That step can move into the script with the Rate Limits API. It exposes the same information as the Rate limits page in the Claude Console (`platform.claude.com/spending/rate-limits`), covering the organization and its workspaces. It also writes: code can set a workspace's rate limits and clear them again, so provisioning automation manages them and nobody edits them by hand.

Reading works at both levels, while setting and clearing apply to workspaces. In the Python SDK the workspace endpoints are under `client.organization.workspaces.rate_limits`. They belong to the Admin API and require Admin API credentials, such as a Console Admin API key.